**Annotated terminal session: restarting self-hosted Claude Managed Agents after freeing a full Docker disk**

The commands below come near the end of a full-disk recovery on a Docker Compose install. A full disk can take PostgreSQL down within minutes, at which point both reads and writes fail. By now the operator has chosen an unneeded session volume, stopped the containers, copied any wanted files and permanently deleted the volume. Restarting the database and preventing a refill remain.

```bash
unset ANTHROPIC_BASE_URL ANTHROPIC_API_KEY ANTHROPIC_AUTH_TOKEN
export COMPOSE_FILE=docker-compose.yml:docker-compose.egress.yml
export COMPOSE_PROJECT_NAME=<project>
docker compose restart postgres
docker compose up -d
```

*Line 1.* This terminal had earlier been used to call the API, so the three variables were set. Left in place, Compose would pass their values to the server, and the server would make its model calls with them.

*Line 2.* The stack uses an extra Compose file, so `COMPOSE_FILE` has to list every file. `docker-compose.yml` belongs in the list, and so would `docker-compose.override.yml` if the stack had one. The line is needed only by stacks with extra files.

*Line 3.* Only a stack with a custom project name needs this export.

*Lines 4 and 5.* Both run from the Compose directory, where `docker-compose.yml` is. PostgreSQL is restarted first, and then the stack is started.

The last stage begins as soon as the stack is up. If a command issued by an agent was what filled the disk, it can run again, so the operator interrupts that agent's session immediately. After that comes freeing more disk space, since one deleted volume was only meant to get the database running.